During a product launch, a plant-identification app promotes a developer to organization admin on Claude Platform for two weeks. The team wants to know what she gains now and what she keeps afterward. The organization has six workspaces, the divisions that separate its projects, and she was manually given Workspace Developer in one of them earlier.

Promotion to the admin or billing role grants automatic access to all workspaces, so she reaches all six without being added to any.

Demotion reverses the automatic part only. When an admin or billing member is moved down to user or developer, they lose access to every workspace except those where a role was manually assigned to them. After the launch she keeps access to her original workspace and loses the other five. If she has taken on work in one of those five, someone must add her to it manually.